A spreadsheet with two columns, "our key" and "not our key," sits open on the screen of a developer who builds music-notation software. Her company is about to add its own key to Claude Enterprise, and she is unsure where to file the words that colleagues type when they look for a project or a coworker.

They belong in the second column. With a customer-managed encryption key (CMEK), search boxes that look up items such as projects, artifacts, or members by name send the typed terms in the request URL. This holds on the web and in the apps. Because the terms are part of the URL, they might be recorded in logs that the company's key doesn't encrypt.

Chat content, project attachments, and artifact content in conversations go in the first column. The lookup terms used to find those items do not.